Priya does data analysis on a Windows laptop and keeps her Python tooling inside WSL, the Linux environment that runs on Windows. She tries to add Claude Code there with `npm install -g`, and npm stops the install with a complaint that the platform doesn't match.

For an npm install of Claude Code inside WSL, the fix is to set npm's operating system to Linux and then repeat the install with `--force`:

```bash
npm config set os linux
npm install -g @anthropic-ai/claude-code@latest --force
```

The order matters: the config command comes first. Priya should not put `sudo` in front of the install. If she is on npm 12, she also has to deal with npm skipping install scripts by default, either by allowing Claude Code's script or by switching to the native installer. This WSL problem belongs to npm installs, and people who used Claude Code's native installer can ignore it.